An `inference_geo` pin is how Claude Managed Agents applies data residency. The value sits in the agent's model configuration, where it fixes the geography that serves model requests for sessions running that agent. The available values are `"us"` and `"global"`. A pin is not final for every session, since a per-session override can be supplied when the session is created. Managed Agents data residency is available on supported models on the Claude API and Claude Platform on AWS.